**What Claude receives from an array-form `systemPrompt`**

When several strings sit next to each other in an array-form `systemPrompt`, the TypeScript Claude Agent SDK puts a blank line between them as it builds each text block. It does this separately for the static strings and for the per-request strings. Claude receives only those joined strings and none of the separator's own text, because the SDK strips the separator out. The separator in question is `SYSTEM_PROMPT_DYNAMIC_BOUNDARY`, the array element exported by `@anthropic-ai/claude-agent-sdk` that marks where the static part ends.